An aquarium's education team relies on an agent to draft a daily "creature of the day" post. The posts aren't appearing, and the developer has already looked through the job's run history without finding a single error.

For a scheduled deployment on self-hosted Claude Managed Agents, meaning a job that starts sessions on a schedule, two causes remain when the runs show no error:

1. **The servers were busy or down.** This leads to late and skipped runs, so the developer checks whether the servers were overloaded or offline around posting time.
2. **The server uses the organization's own authorization service.** Schedules don't run on a server set up that way.

If the runs had shown an error, the fix would depend on whether the scheduled deployment is paused, archived or active.